Last season's agent setup at a ski-rental company is being retired, yet a few conversations about damaged equipment still run on it. The developer has to pick between freezing it and removing it outright.

In Claude Managed Agents (beta), that setup is an environment, the resource a session names through `environmentID`. The PHP SDK offers two ways to retire one, and they differ in how they treat sessions. Archiving makes the environment read-only and lets existing sessions continue. Deleting works only if no sessions reference the environment.

```php
// Read-only; existing sessions continue
$client->beta->environments->archive($environment->id);

// Only if no sessions reference it
$client->beta->environments->delete($environment->id);
```

With equipment conversations still pointing at the old environment, `archive` is the call that fits the ski-rental case. `delete` suits an environment that no session refers to, such as one created by mistake and never used.